**Why a billing connection's token response has no refresh token**

When a code exchange for a Claude Platform OAuth billing connection returns an `access_token` but no `refresh_token`, the customer didn't approve the scope that grants one. An app that wants to renew its access tokens through refreshes has to ask for `offline_access` in the authorization request. For a connection that bills a customer's Claude organization, that scope can't stand alone: it must accompany `billing:attribution`. Claude Platform OAuth is in beta, so this behavior can change.